**"Where can I access Claude?"**

"Where can I access Claude?" is the Claude Help Center article that names the locations where Anthropic's Claude is available. It consists of a single list that runs from Albania to Zimbabwe, with one entry per location. Entries include large countries such as Brazil, India and the United States, and small ones such as Nauru and Vatican City. The article's address is https://support.claude.com/en/articles/8461763-where-can-i-access-claude.